Keeping a record of handled event IDs is what makes catching up safe for a Rust client of Claude Managed Agents (beta). After a dropped stream is reopened, the client goes through the session's history and compares each event's ID with that record. An ID that is already in it means the event is skipped, and a new ID means the event still needs handling. With `events` bound to `client.beta().sessions().events()`, the history to deduplicate comes from `events.list(&session.id).auto_pager()`.